`paused_reason.error.type` on a scheduled deployment in Claude Managed Agents (beta) tells why the platform paused the deployment's cron schedule after a failure. When a trigger meets an unrecoverable session-creation error, such as an archived environment or an archived vault, it records a failed deployment run and pauses the deployment. The value in `paused_reason.error.type` mirrors the `error.type` of that failed run, for example `environment_archived_error`.